Netflix's agents use memory in Claude Managed Agents to carry context across sessions, according to Anthropic. The context they carry includes insights that took multiple turns to uncover and corrections that a human made mid-conversation. Anthropic says this takes the place of manually updating prompts and skills.